**`ant apply` and resources created elsewhere**

`ant apply`, the Anthropic CLI command that syncs Managed Agents resources from files in a repository, has no way to adopt an existing resource. If an agent or other resource was made in the Console, with `ant beta:agents create`, or through an SDK, it stays outside the command's management. Writing a file that describes that resource and applying it creates a second resource instead of updating the original.